A developer of a chess coaching app adds a `role: "system"` message to a conversation with Claude on Amazon Bedrock's `bedrock-runtime` endpoint. The message sets `output_config.effort` just before a tricky endgame. The InvokeModel call fails with a 400 error:

```
messages.4.output_config: Extra inputs are not permitted
```

The general form is `messages.N.output_config: Extra inputs are not permitted`, and `N` gives the index of the `system` message within `messages`. Here it points to the message at index 4.

Changing effort this way is called per-message effort, and it is in beta. The error can appear when either of its two requirements is unmet. The first check is whether the request sends the `mid-conversation-output-config-2026-07-01` beta. The second is whether the model is listed as supporting per-message effort for Amazon Bedrock (`bedrock-runtime`). Both need to be true.